While exploring Anthropic's Python client for the Claude API, a developer might find a handy internal piece of the library that can be imported but appears nowhere in the documentation. Building on it is risky, since it could change incompatibly in the next minor release. The Anthropic Python SDK's versioning policy allows this for library internals that are technically public yet not intended or documented for external use.